After Claude Enterprise members move to unified Claude, which brings chat and Claude Cowork together, most of their usage of the two is reported on the "Chat and Cowork unified" line. An admin reviewing connector or skill use should expect a gap, because two analytics cards leave that line out so far: Top connectors and Top skills. The omission concerns reporting, as the counting and billing of usage stay the same.